Nine values can identify the kind of rate limiter in the beta endpoints that list and set workspace rate limits in the Claude API. Among the nine are these three strings:

```
"fast_itpmca"
"fast_otpm"
"input_tokens_per_minute"
```

Six further values complete the set. The type that covers all of them is named `BetaWorkspaceRateLimitType`, which the Claude API reference describes as the rate limiter type.